Being Workspace Admin of a Claude Platform workspace lets a member create personal keys and legacy workspace keys in it (the Claude Code workspace excepted). Some other keys are decided elsewhere. Whether the member can make a key for a service account, a key that is scoped to the whole organization, or a key for the organization's default workspace depends on a different setting: the member's organization role.